# Briefing: the Claude Tag custom gateway sample

**What it is.** The GitHub repository `anthropics/claude-tag-wif-gateway-sample`, titled "Claude Tag Custom Gateway — Sample Implementation", is a reference implementation of the gateway connection that the Claude Tag documentation describes under Federated cloud access, "Connect a gateway".

**Support status.** The repository is sample code. It is not maintained, it accepts no contributions, and it is not a supported product. Its README says that the code is meant to be read, adapted and reviewed against your own security requirements before any production use.

**Who sets up a connection.** According to the README, Federated cloud access is in public beta. An organization Owner, or an admin with full Claude Tag management permission, connects gateways in Claude Tag admin settings. Anthropic takes no part in that setup.

**How calls arrive.** Once an endpoint is registered, Anthropic calls it directly. Each request carries a Claude Tag identity token as a bearer token in the `Authorization` header.

**What the sample exposes.**

- `GET /` or `POST /` is a readiness probe. It confirms only that the caller's token is valid and maps to a principal, an identity in the operator's own system.
- `GET /list-services` is a discovery route that lets the agent learn at runtime what the gateway offers. The README presents it as one useful pattern for making a gateway discoverable to the model.
- `/services/{name}/...` proxies the request to a mapped downstream service.

**Which credential goes downstream.** The proxy injects a downstream credential that it reads from an environment variable. The Claude Tag token is never forwarded to the downstream service.